**Moving my load-test script from the MCP Inspector CLI to mcpdo. My parser reads `.result` from the JSON. What changes?**

Your parser will need a fix. With `--format json`, `mcpdo tools/call --load` prints the summary object directly, without the CLI's `{ "result": … }` wrapper, and it asks the daemon not to send progress lines. The default, `--format text`, shows the same readable summary table as the CLI and writes progress lines to stderr during the run.

Your load flags carry over, with two exceptions: mcpdo accepts neither `--output` nor `--load-workers`. Gating behaves the same way too. If a threshold or baseline is breached, mcpdo prints the summary, then exits `10` with the envelope `code` the CLI would use.